Two rules govern how an operator handles files taken from a self-hosted Claude Managed Agents session, for instance after pausing an agent that started deleting files. The destination for unpacking should be a folder with nothing in it. The copying tool should be one that doesn't follow the symbolic links it meets in `/workspace`, the session's file volume. One tool with that behavior is `tar`.